An on-call engineer finds that the proxy in front of a sandboxed workload exited, yet the process that approves its requests never crashed; it had only stopped reading its input for a while. The proxy is srt-proxy, from Anthropic's Sandbox Runtime, and the approving process is its decider. The proxy writes frames (protocol messages) to the decider and bounds how much may sit unread. The limit on frames written to the decider and not yet read by it is about 117 MiB. Past that amount the decider counts as dead, even if its process is still running. A dead decider means that pending requests get 503 and the proxy exits, so a decider has to keep draining its stream.